# How to Avoid Compaction Errors in the Claude Messages API

A compaction request to `POST /v1/messages` summarizes conversation content, and a `compaction` block is what the conversation returns and the client sends back in `messages`. Each mistake below produces HTTP 400 with a code in `error.details.error_code`.

**1. Ask for compaction only when the conversation is ready.**
- Make sure the request does not end on an unfinished `assistant` turn, which gives `compaction_incomplete_turn`.
- Include `user` or `assistant` content in `messages`. With nothing to summarize or adopt, the API answers `compaction_nothing_to_summarize`.
- Watch how many distinct tools the conversation references. More than a `compaction` block can record gives `compaction_too_many_tool_references`.

**2. Put the block in the right place.** It has to be the first block of the conversation, and it cannot sit in a `system` message. Either violation returns `compaction_block_misplaced`.

**3. Send one block.** When `messages` holds more than one `compaction` block with content, the result is `compaction_block_ambiguous`. Keep the block the conversation returned last and drop the others.

**4. Leave the block's fields as they were returned.** The API checks three of them:

| Field | Failure | Code |
|---|---|---|
| `content` | Differs from the text the `signature` recorded | `compaction_content_mismatch` |
| `signature` | Does not verify | `compaction_signature_invalid` |
| `tool_changes` | Differs from what came back with the block | `compaction_tool_changes_mismatch` |

Rewording the block's text before resending it, for example, makes `content` disagree with its `signature`.